**What happens when a Claude Code mod hook fails or raises further events**

A mod hook's own calls can raise events beneath them. As of Claude Code 2.1.301 (October 15, 2026), those events pass over that hook without consulting its error handler. A thrown error or a timeout in the hook is the only thing that still makes the handler run. The handler in question is the hook's `.catch`.